**Mailtrap MCP server: `send-email` and the template tools**

`send-email` is the tool for sending email in the Mailtrap MCP (Model Context Protocol) server, a plugin in the Claude marketplace. The same server has four tools for managing email templates:

```
create-template
list-templates
update-template
delete-template
```

Three of these names use the singular "template", while the listing tool uses the plural, `list-templates`.